A nonprofit's volunteer coordinator keeps finding old charts in shared folders with no hint of which months they cover or where the numbers came from. She wants new ones to explain themselves.

The graphing skill in the claude-tag-data-viz plugin (GitHub repository anthropics/claude-tag-plugins) assigns each line of text a job. The title states what the chart shows, the subtitle carries the time range or scope, and the source caption says where the data came from and when. Any of the three should be skipped only deliberately. The skill's `chartkit` library, imported as `ck`, draws them with `finish`, which sets a left-aligned bold title, a muted subtitle and a small provenance caption on the matplotlib axes `ax`:

```python
ck.finish(ax, title="What the chart shows", subtitle="scope or time range",
          source="source: where the data came from, date")
```